When a library consortium's reporting tool grows a new page listing Claude groups, its developer spends an hour hunting for a checkbox that would widen what the current credential can read.

A Compliance Access Key, the Compliance API credential with the prefix `sk-ant-api01-...`, keeps the scopes chosen at creation and cannot gain more afterward. A scope is a named permission such as `read:compliance_org_data`, which the groups endpoints accept. While the key lacks an accepted scope, the Compliance API answers with 403 and the type `permission_error`, and retrying the same request does not help.

The developer should read the 403 message, where `Got:` lists the key's scopes and `Needed one of:` lists what the read endpoint accepts. Next comes creating a new Compliance Access Key with the missing scope selected, switching the tool to it, and resending the request. The new secret is shown in full only once.